To cover every workspace of a Slack Enterprise Grid in a Claude Tag audit, an administrator needs claude.ai in addition to API calls. Some workspaces may be missing from the API's results, namely those that haven't been set up. This gap affects List Slack Workspaces, the first call of an organization-wide audit with the Claude Tag API, which Claude Enterprise organizations alone can use and which is currently in beta.